A support lead named Hannah is halfway through writing a one-click operation that labels urgent customer emails. To keep the draft away from her chat assistant, she has been moving the file to her desktop and back.

Renaming the file is enough. In the email-agent demo of the anthropics/claude-agent-sdk-demos repository, the Actions Specification (v2) gives the TypeScript `ActionsManager` class a `loadAllTemplates()` method. It clears the map of action templates (files that define a one-click operation) and then filters the files in `agent/custom_scripts/actions`:

```typescript
if (file.endsWith(".ts") && !file.startsWith("_")) {
  await this.loadTemplate(file);
}
```

Only names that end in `.ts` and don't start with an underscore are loaded, and the method returns an array of the loaded template configs. If Hannah calls her draft `_label-urgent-customer-support.ts`, it stays in the folder without becoming a template. Removing the underscore makes it eligible on the next load.